Priya runs IT for a logistics firm on a Claude Enterprise plan and wants each department to get different features, decided by team rather than person by person. Groups combined with custom roles do this, and the recommended order is:

1. Build custom roles with the permissions you want in Organization settings > Roles.
2. Create groups in Organization settings > Groups, or sync them from your identity provider.
3. Assign the custom roles to the groups.
4. Put members into the right groups.
5. Change each member's organization role to Custom.
6. Turn on, at the organization level, the features you want to control per group.

Step 6 must come last, or some members could briefly reach a feature through their old role. Afterward, a member's effective permissions come from their groups and the custom roles assigned to those groups.